**Q: My colleagues are brand new to chatting with Claude. If I can only get one habit across in the first session, what should it be?**

Teach them to iterate, which means refining Claude's answer through follow-up turns instead of stopping after one message. Anthropic's AI Fluency Index identifies iterating as the signature move for Chat, the behavior that most reliably lifts the other fluency indicators. Chat users who iterate show stronger fluency on every other dimension the Index measures. Users who send one message and leave show almost no critical evaluation at all. Iteration creates the space where other skills develop, so a Chat curriculum that doesn't establish it early will struggle to build anything on top of it.